# Glossary of terms for creating user profiles on Claude Platform

**User profile.** A record that you create for each end customer with `POST /v1/user_profiles`. The call returns an opaque ID that starts with `uprof_`. You can create and use one without giving Anthropic identifying information about the end customer.

**`access_type`.** The field that states how the end customer reaches Claude through you. It is sent at the top level, next to `name` and `metadata`.

**`application`.** The `access_type` for an end customer who uses your product. It is the default, and it is set when you leave the field out.

**`passthrough`.** The `access_type` for a company that buys API access from you, such as through your gateway. You must send it explicitly. This is the one situation in which any field is required.

**`external_user_details`.** The object that holds `entity_type`, `country`, `reference_id`, `onboarded_at`, `account_status`, `name_hash` and `email_hash`. Here `country` means the end customer's country, not yours. Each value can be replaced later but can't be cleared, so an unknown value is left out instead of filled with a placeholder.

**`name_hash`.** The field in `external_user_details` that you send instead of the optional `name` when you can't share the name.

**`email_hash`.** The field in `external_user_details` that represents an email address. A user profile has no field for the address itself.

**`workspace:developer`.** The scope needed on the access token that creates and manages user profiles. The token must be for the organization that serves your end customers, and the credential also needs the developer role or higher. Workload Identity Federation is one source of such a token. An Admin API key isn't needed.